Checking whether a product is available on Zapier is normally done through Zapier's MCP connection in Anthropic's Small Business plugin, since the plugin's `.mcp.json` file declares the Zapier MCP. With that connection present, the build-connector skill's instructions take two moves. Claude first asks `ToolSearch` for Zapier's discovery tool for apps and actions, and then supplies that tool with the exact name of the product. The tool is called `discover_zapier_actions`.